A treasury analyst is curious whether the assistant that her colleagues use for receipts has anything for her own work with funds, currencies and incoming bills. The tool list on the marketplace page of the Payhawk plugin for Claude goes beyond expenses and cards. It also includes:

```
budgets
get_fund_account
get_fx_rate
get_invoice_inbox
get_merchant
execute_payql_query_async
get_payql_catalog
draft_playbook
get_playbook
dispatch_widget_action
get_job_status
get_agent_job_status
```

By name, `get_fund_account`, `get_fx_rate` and `get_invoice_inbox` are the closest match to her interests, with `budgets` beside them. Two of the tools carry `payql` in their names, two carry `playbook`, and two end in `job_status`. To try them she needs an active Payhawk account, connected through her Payhawk login via OAuth.